**Why a whole folder turned read-only**

An accountant reports that Claude Desktop can no longer write anywhere under `~/Work`. The administrator had marked only `~/Work/%X%/a` read-only in `allowedWorkspaceFolders`, but `%X%` isn't set on that laptop.

Claude Desktop v3.6556.1 (2026-10-22) stopped ignoring such entries. When a read-only entry's `%VAR%` is unset or unsupported on a device, the folder holding the variable becomes read-only, here `~/Work`. If the entry starts with the variable, every allowed folder becomes read-only. On an SSH host, any `%VAR%` counts as unsupported.

There is one exception. A variable that only another operating system sets, such as `%APPDATA%` on macOS or on an SSH host, still leaves the entry without effect there. The administrator's fix is to set the variable on the laptop or write the path out in full.